**Q:** Model chosen, prompt tuned, cheaper setting retested. How do I set up the last eval run before shipping this lower-cost Claude config?

**A:** Re-sample effort around your chosen point with at least three runs (n>=3), and make that the joint confirm of the complete configuration: model, prompt and effort together. It comes after the prompt climb and after the one-cell retest, so if that retest promoted a cheaper model or effort level, the promoted configuration is the one under test. Register the run and its adoption gates before it fires, and use held-out cases if you have any. Report this run's result as the outcome of the cost-reduction search, in place of scores from the selection rounds.